# How to delete a pending invite with curl

These steps use the Delete Invite endpoint of the Claude API, a beta organization endpoint that deletes an organization invite while it is still pending.

**1. Set two shell variables.** Put the ID of the invite in `INVITE_ID` and your API key in `ANTHROPIC_API_KEY`.

**2. Send a DELETE request.** The invite ID goes at the end of the URL, in the place of `{invite_id}` in `https://api.anthropic.com/v1/organizations/invites/{invite_id}`:

```bash
curl https://api.anthropic.com/v1/organizations/invites/$INVITE_ID \
    -X DELETE \
    -H 'anthropic-version: 2026-10-21' \
    -H "Authorization: Bearer $ANTHROPIC_API_KEY"
```

The `-X DELETE` flag sets the HTTP method. Authentication travels in the `Authorization: Bearer` header, followed by the key. The other header, `anthropic-version`, is an optional string for this endpoint; the command above sends `2026-10-21`.

**3. Read the reply.** Success comes back as HTTP 200 with a JSON body like this one:

```json
{
  "id": "invite_015gWxCN9Hfg2QhZwTK7Mdeu",
  "invite_id": "invite_015gWxCN9Hfg2QhZwTK7Mdeu",
  "type": "invite_deleted"
}
```

The two identifier fields match. If your script stores the ID, take it from `invite_id`, because `id` is deprecated.